**Is the "What next?" list at the end of a `/policy-redraft` memo always the same, or does it change with the situation?**

It is supposed to change. The `/policy-redraft` skill, part of the regulatory-legal plugin in Anthropic's claude-for-legal repository, closes its Policy Redraft Memo with a next-steps decision tree. The template lists five options: apply and get sign-off, get more info, escalate, watch and wait, or something else.

Claude is told to customize those options to what the redraft actually produced. If the rule status is unverified, meaning Claude couldn't confirm that the rule is in force, option 2 (get more info) moves up. If the policy owner isn't set, option 3 (escalate) gets specific.